A developer maintains a nightly teardown job for short-lived test environments. The job sometimes times out and runs again, so she keeps a text file of the sign-in rules she has already retired, to avoid retiring one twice.

The file is unnecessary. The Claude API's beta Archive Federation Rule endpoint, `POST /v1/organizations/federation_rules/{federation_rule_id}/archive`, is idempotent, meaning that a repeated call leaves the same result as the first. A federation rule binds an external OIDC identity to Anthropic. When an already archived rule is archived again, the endpoint returns the rule with its original `archived_at` timestamp, so the recorded time is that of the first archive. Her job can simply resend the request after a timeout. Each attempt needs an OAuth access token with the `org:admin` scope; an Admin API key is not accepted.